**The three core primitives of MCP**

The Model Context Protocol (MCP) has three core primitives for connecting Claude to external services: tools, resources, and prompts. An MCP server exposes them, and an MCP client consumes them. A tool might read or edit a document, a resource exposes read-only data, and a prompt supplies pre-crafted instructions for a common workflow such as document formatting.